Web search pricing on the Claude API has two parts. The first is a per-search fee of $10 USD for every 1,000 searches, which works out to one cent per search. The second is the standard token cost of the content that searches generate. The search fee is added to token charges and does not replace them, so a request in which Claude uses the web search tool pays for its searches and also for its tokens.